**"Voyage AI platform key" and "Atlas model API key" are different credentials**

A Voyage AI platform key is an API key issued by the Voyage AI platform. It is distinct from a model API key, which is created in a MongoDB Atlas project and works with `ai.mongodb.com` (or, if scoped to a geography, with that geography's endpoint). For applications that hold the platform kind, MongoDB's documentation provides a guide titled "Migrate your applications to use the Atlas Embedding and Reranking API".